# Planning A/B tests that respect the Claude prompt cache

An experiment that varies a request setting also varies cache behavior, which can distort cost and latency comparisons. Prompt caching in the Claude Messages API stores a prompt prefix in three ordered levels: `tools`, `system`, `messages`. Invalidating one level also invalidates every level after it. Before switching a running conversation from one arm to another, classify the variable under test.

**Most disruptive: tool wording.** Rewriting a tool's description, renaming it or altering its parameters invalidates tools, system and messages together.

**Middle tier: web search and speed.** Turning web search on or off modifies the system prompt. The tools cache stays valid, while the system and messages caches are lost. Moving between `speed: "fast"` and standard speed has the same reach.

**Narrowest: `tool_choice` and images.** A different `tool_choice`, or an image added or removed at any point in the prompt, invalidates message blocks only.

**Model-dependent: thinking and effort.** The API renders the thinking configuration into the prompt. That configuration is the mode and, in extended mode, `budget_tokens`. Any change to it invalidates cached messages, and on models that render it ahead of tools and system, those caches go too. A new `output_config.effort` value is described more loosely: it can invalidate messages, and on some models the two earlier levels as well.

**Two ways to vary effort safely.** A control arm may state the model's default effort explicitly, because doing so is equivalent to leaving the field out and invalidates nothing. On a model that supports per-message effort, a treatment arm can deliver the new effort in a `role: "system"` message inside `messages`, which leaves the cached prefix intact.